**`√` and `×` in `claude mcp list` on Windows**

`√` and `×` are substitute symbols that some legacy Windows consoles show in the output of `claude mcp list`, the Claude Code command that reports the status of Model Context Protocol (MCP) servers. They stand in for `✔` and `✘` respectively. The swap happens because those consoles don't support the usual Unicode glyphs. The default console on Windows 10 is one example.